The close-month skill is part of Anthropic's small-business plugin, kept in the GitHub repository anthropics/knowledge-work-plugins. It runs month-end as a chain of three other skills. First, month-end-prep reconciles the ledger against every connected payment processor and writes the profit-and-loss (P&L) narrative. Next, cash-flow-snapshot refreshes the 30/60/90-day forecast using the newly closed numbers rather than raw ones. Finally, report-builder publishes and distributes the close packet.